Different Express routes in a Zoom integration can demand different OAuth scopes. Fetching a meeting at `GET /api/meetings/:id` needs `meeting:read` in one example, while creating one through `createMeeting` at `POST /api/users/:id/meetings` needs both `user:read` and `meeting:write`:

```javascript
app.post('/api/users/:id/meetings',
  requireScopes(['user:read', 'meeting:write']),
  async (req, res) => {
    const meeting = await createMeeting(req.params.id, req.body, req.headers.authorization);
    res.json(meeting);
  }
);
```

Each route passes its own scope list to the `requireScopes` middleware, as shown in the Authorization Patterns reference of the partner-built Zoom plugin for Claude.